**Marking a thread as failed too early**

A progress view that turns a thread red at its first rate-limit or overload error can be wrong. In a Claude Managed Agents workflow run (beta; one execution of a program the agent wrote), the server may be retrying the model request while the thread is still at work. On a `session.error` of type `model_rate_limited_error` or `model_overloaded_error` in the thread's own stream, failure is shown by `exhausted` and an ongoing retry by `retrying`. Both values are found in `retry_status.type`.